Part 0 of the `cold-start-interview` skill, the one-time setup in Anthropic's `legal-clinic` plugin for law school clinics (repository anthropics/claude-for-legal), comes before anything else in the interview. It has three components: a role check on whether the user is the clinic's supervising attorney, a set of ethical and confidentiality preconditions, and a check of which integrations are connected. Claude is told to write the Part 0 answers to the plugin config, the clinic's CLAUDE.md file, under the headings `## Who's using this` and `## Available integrations`.